**New Code tab sessions still open on a model the admin removed**

After an administrator stops dictating a starting model, Claude Desktop's Code tab can keep opening new sessions on the old one. That continues until the user chooses a model themselves, before sending the first message of a session, and they need to do it in every folder they work in. The administrator's part comes first: delete the `model` key from all managed sources that contain it, then ask users to restart Claude Desktop.